**Following a dataset through a Managed Agents session, start to finish**

An analyst wants a Claude agent to turn `orders.csv` into a written summary, guided by a screenshot of the desired layout. Managed Agents runs the agent in a session that has its own sandbox, and the Files API carries files in and out.

The analyst first uploads both files and receives a `file_id` for each. The two then enter the session by different routes. The CSV is mounted as a session resource, so it appears under `/mnt/session/uploads`, where the agent can read it but not change it. The screenshot is referenced by `file_id` in an `image` block of a `user.message` event; a `document` block in the same kind of event is the other option for suitable files.

The agent saves its summary in `/mnt/session/outputs/`, the directory whose files can be downloaded with the Files API. To find it, the analyst lists files with `scope_id`, which restricts the list to that one session. This is a beta Files feature that needs a Managed Agents beta header, so the Python SDK call goes through `client.beta.files`. A download in Python takes this form:

```python
file_content = client.files.download(file_id)

file_content.write_to_file("downloaded_file.txt")
```

Pointing that code at the ID of `orders.csv` returns a 400 error. Uploads are marked `"downloadable": false`, unlike files made by skills or the code execution tool, so the analyst keeps the original locally.

None of the Files API calls here (upload, list, download) is billed, and neither are metadata reads or deletions. If the analyst later uses an uploaded file in a Messages request, its content is priced as input tokens.